# A conversation about an allow entry that might not be needed

Priya and Tomás administer Claude Tag for a Claude Enterprise organization, the only kind that can use the beta Claude Tag API.

**Priya:** I'd like to add an allow domain entry for `status.example.com` to our Bundle so the permission is written down. The channel's environment, Claude's sandbox, already allows that host, so nothing changes.

**Tomás:** Something can change. Right now no entry or credential matches, so Agent Proxy, the network layer, follows the environment's network access setting. What would you send in `match`?

**Priya:** Only `hosts`.

**Tomás:** Then the `bundle_domain` object comes back with `"ports": [443]`, `"methods": ["GET", "HEAD", "OPTIONS"]`, `"path_patterns": null`, and `"condition": null`. Those are the allow defaults. A block entry is much wider by default: every port, method, and path.

**Priya:** A `POST` wouldn't match my entry, so it falls back to the environment.

**Tomás:** Not in this case. Once an entry names a host and allows only some methods or paths, Agent Proxy refuses unmatched requests to that host. The `POST` that works today would be refused. An allow entry on an already allowed host can also break client certificates.

**Priya:** How do I keep `POST`?

**Tomás:** List it in the match fields, and do the same for any port you need. In the Python SDK:

```python
import anthropic

client = anthropic.Anthropic()

domain = client.beta.organization.claude_tag.bundles.domains.create(
    "capp_011CZkZjLP1cWxj5EtMmdgbq",
    match={
        "hosts": ["status.example.com"],
        "methods": ["GET", "HEAD", "OPTIONS", "POST"],
    },
    action={"type": "allow"},
)
```